The skill named `pyvar-liquidity-risk` is the one component included in the Pyvar Liquidity Risk plugin, which is listed in the Claude marketplace. Its job, as the listing describes it, is to run pyvar's 40 liquidity-risk functions. Those functions are executed on the live pyvar.com API. Under the heading "What's included", the plugin's page shows this single entry and labels it a Skill.